The scope of a Claude Code MCP (Model Context Protocol) server, meaning `local`, `project` or `user`, is set at the moment the server is added and stays fixed afterward. Changing it takes two steps: remove the existing entry, then run `claude mcp add` again with the new `--scope` value. Removing first leaves the server with a single definition. This command deletes a `local` entry named `claude-code-docs`, and it can be skipped if that entry is already gone:

```bash
claude mcp remove claude-code-docs --scope local
```